Stop first, start second: that is the pod order for rollouts on a Claude Enterprise MCP tunnel Helm install that has to operate at the tunnel client limit. The order carries a risk for single-replica installs, whose cluster is disconnected while the rollout runs and remains so should the replacement pod fail to connect. Operators who accept this set `gateway.strategy` to `type: RollingUpdate` with `rollingUpdate: {maxSurge: 0, maxUnavailable: 1}`, merged into the `gateway` key already in `values.yaml`.